**I handle leave questions all day, and someone suggested hooking Claude up to Remote. Which tools does that connector have for time off, holidays and calendars?**

Remote MCP, the connector in Remote's Claude marketplace listing, has seven tools for time off and calendars:

- `get_employee_time_balance`
- `get_timeoff_leave_policies_summary`
- `list_employee_timeoffs`
- `get_employee_timeoff`
- `list_paid_timeoff_days`
- `list_employee_holidays`
- `get_work_calendar`

Watch the spelling when referring to them: the names write "timeoff" as one word, and the plural `list_employee_timeoffs` is a different tool from the singular `get_employee_timeoff`. Time off is one of the areas of global employment that, according to the listing, Remote operates.